**Why the claude-for-legal plugin list is not alphabetical**

The `plugins[]` array in the `claude-for-legal` marketplace is kept in a curated display order, so it currently raises a known warning about sorting. Anyone adding a new plugin is told to ask first and not to reorder the entire array on their own initiative. The rule behind the warning expects case-insensitive alphabetical order by name. It belongs to a set of eleven marketplace invariants (I1–I11) that `claude-plugins-official` adds over schema validation and that `claude-for-legal` also follows, and it is numbered I1.